**Q: Slack guests in a channel. Which Terraform setting controls what Claude does?**

That is `settings.guest_policy` on the `anthropic_beta_claude_tag_slack_workspace` resource in the Anthropic Terraform provider. It sets what Claude does in a channel while a Slack guest is in it, and it has three optional nested attributes: `allow`, `channel_only` and `restrict`. Null clears the policy.

Be careful with clearing it, which also happens when you leave `guest_policy` out of `settings`. Clearing a stored `restrict` can let Claude answer in the workspace's channels while a guest is in them. The API can also refuse to clear `guest_policy`, in which case the apply fails and changes nothing, and the fix is to add the stored value to `settings`.